# Does installing a Claude Code plugin refresh the marketplace catalog?

Claude Code finds a plugin by looking it up in a local copy of the marketplace catalog. Whether that copy is refreshed depends on how you name the plugin and where you run the install.

**With the marketplace in the name.** Both `/plugin install` in a session and `claude plugin install` in the shell refresh the named marketplace before the lookup when you write `name@marketplace`. The marketplace's auto-update setting plays no part, and neither does `DISABLE_AUTOUPDATER`. Should the refresh fail, the install continues from the cached catalog, and `claude plugin install` reports `marketplace not refreshed`.

**With the bare name, in a session.** `/plugin install` searches the cached catalogs first. Only after a miss does it refresh, and then only the marketplaces that have auto-update on.

**With the bare name, in the shell.** `claude plugin install` reads the cached catalogs and refreshes nothing.

## When `name@marketplace` doesn't refresh

Claude Code goes without the refresh in these cases:

- The marketplace was added from a local `file` or `directory` source.
- It is defined inline in settings with a `settings` source.
- A seed directory supplies it.
- Claude Code already refreshed it within the last 30 seconds.
- `CLAUDE_CODE_DISABLE_NONESSENTIAL_TRAFFIC` is set.
- Managed settings block it.

The last case differs from the others, because Claude Code refuses the install as well.